A translation bureau's backup job pulls the files of every plugin each week. To confirm the job worked, the developer counts download events on the Compliance API Activity Feed, and the count never matches the number of files on disk.

The feed cannot confirm such a job. Reads through the Plugins API, which serves Claude Enterprise organizations, are not recorded there: listing plugins, looking one up and downloading an organization-owned plugin's files all leave no event. The single exception is downloading the archive of a member-owned plugin, which emits `claude_plugin_archive_accessed`, and even that record is not guaranteed.

The job should judge success from its own responses to `GET /v1/organizations/plugins/{plugin_id}/versions/{version}/content` and treat any `claude_plugin_archive_accessed` events as an incomplete record.